Every quarter, a university's secrets manager replaces the keys that Claude uses in departmental Slack channels. This time one replacement fails with `credential_read_only`. Daniel, who owns the job, also sees `domain_read_only` when he tries to edit a rule for a library website. He plans to put both calls in a retry loop.

Both errors come from the Claude Tag API, which is in beta and available on Claude Enterprise plans. The API edits the contents of bundles: credentials, which let Claude call a service without seeing the secret, and domain entries, which allow or block a host. When it returns `credential_read_only` or `domain_read_only`, the change to that credential or domain entry is made in claude.ai instead of through the API.

Daniel can drop the retry loop, have the job read `error.details.error_code`, and flag these two codes for a person to finish in claude.ai.